The Windmill HR connector for Claude covers 1:1s, meaning one-on-one meetings, in three ways. It can create recurring 1:1s, it can prepare shared agendas and keep them updated, and it can check which meetings are coming up. Each of these actions takes place in Windmill, the performance review platform, and is requested by the user from within Claude.